The `k12-lesson-differentiation` skill from Anthropic uses different file formats for a math figure depending on where it goes. On a Design artboard, which is one printed page of the Design canvas, Claude places the `<svg>` element. A Claude Doc takes an uploaded picture, not pasted SVG, and the skill warns that an uploaded SVG drops out of the Doc's Word and PDF exports. For a Doc, Claude therefore saves a PNG, which in matplotlib is:

```python
fig.savefig("figure.png")
```